Anthropic-hosted Microsoft Foundry, the Claude API, and Claude Models on Google Cloud (Google managed) share the longest model list for compaction and preserved thinking, a Messages API beta in which thinking blocks can stay valid in turns kept after the API's summary. All three support the same nine models: Claude Fable 5.2, Claude Fable 5.1, Claude Mythos 5.2, Claude Mythos 5.1, Claude Opus 5.6, Claude Opus 5.5, Claude Sonnet 5.6, Claude Sonnet 5.5, and Claude Haiku 5.5.